The Oxylabs Web API plugin is a listing in the Claude marketplace, and Oxylabs is the company that makes it. Once added to Claude, the plugin supplies three capabilities: live web search, page reading and company lookup. All three run through the Oxylabs Web API, the service that gives the plugin its name.